**Briefing: the Private Equity plugin for Claude**

Private Equity is a plugin in the Claude marketplace on claude.com. Its listing summarizes it as "Private equity deal sourcing and workflow tools: company discovery, CRM integration, and founder outreach." CRM refers to a firm's customer relationship management system, where contacts and relationships are recorded.

**Purpose.** The plugin is meant for four kinds of private equity (PE) work: screening deals, running due diligence, building investment committee (IC) memos, and tracking how portfolio companies perform.

**Skills.** Six skills are listed as included with the plugin:

- ai-readiness
- dd-checklist
- dd-meeting-prep
- deal-screening
- deal-sourcing
- ic-memo

In these names, "dd" is short for due diligence and "ic" for investment committee.

**Slash commands.** Six commands, each beginning with a slash, are listed alongside the skills:

| Command | What it does |
|---|---|
| `/ai-readiness` | Scan the portfolio for the highest-leverage AI opportunities |
| `/dd-checklist` | Generate a due diligence checklist |
| `/dd-prep` | Prep for a diligence meeting or expert call |
| `/ic-memo` | Draft an investment committee memo |
| `/portfolio` | Review portfolio company performance |
| `/returns` | Build IRR/MOIC sensitivity tables |

IRR is internal rate of return and MOIC is multiple on invested capital, two measures of investment returns.

**Names to keep straight.** Three names appear in both lists: ai-readiness, dd-checklist and ic-memo. Meeting preparation goes by dd-meeting-prep among the skills and `/dd-prep` among the commands. The names `/portfolio` and `/returns` appear in the command list, while deal-screening and deal-sourcing appear in the skill list.